`scan_failed` is the `error_code` that the Update Plugin endpoint of the Claude Enterprise Plugins API sends with HTTP 400 when the requested version did not pass its content scan and therefore cannot be served. It applies in organizations that have content scanning enabled. The refusal covers a version whose `content_scan.status` is `errored`, and a version whose `content_scan.assessment` is `fail` or `unknown`. An assessment of `warn` does not trigger it, so such a version is accepted.